**Keeping a session stream loop from hanging**

A loop that reads a Claude Managed Agents session event stream (beta header `managed-agents-2026-04-01`) and quits only when the stop reason is `end_turn` can hang. Sessions also go idle while awaiting a tool confirmation or after exhausting their retries, and such a loop keeps waiting in those cases. The fix is to break on any `session.status_idle` event, whatever the reason. Before breaking, read `ev.stop_reason.type` in the Python SDK and report it when it differs from `end_turn`, so the cause of the stop is visible.